Anthropic's sales team is the contact for an organization admin who can't see the Claude Console's **HIPAA compliance** card, provided the cause is not the company's confirmation that the organization processes no protected health information (PHI). Anthropic then executes the Business Associate Agreement and turns on HIPAA readiness for the organization. A different symptom calls for a different contact: when the card appears but its **Enable** button is disabled, ask Anthropic support or your account team.